A network administrator's company reaches the internet only through a proxy, and developer machines set just one catch-all proxy variable. After an update he needs to know whether Claude Code still fetches the organization's settings through it.

It does not, as of Claude Code 2.1.323. That release changed organization settings and policy requests so that they no longer use a proxy set only by `ALL_PROXY`. If a network needs a proxy for these requests, `HTTPS_PROXY` must be set. The administrator's fix is to set `HTTPS_PROXY` to the company proxy on each machine that runs Claude Code, because a machine with `ALL_PROXY` alone will not send organization settings and policy requests through the proxy on 2.1.323.